**Verifying a single sign-on setup in the Claude for Government tenant portal**

Saving a single sign-on configuration in Claude for Government triggers validation that depends on the protocol. For SAML, the identity provider's signing certificate has received additional checks since release 2026.09.15.1. For OIDC, the Issuer has been compared with the provider's published value since release 2026.09.16.1. A tenant admin who wants to confirm that their own login through the identity provider works can open Identity and access, go to the Single sign-on settings, and use Test sign-in, which also arrived in 2026.09.16.1.